**With doc-coauthoring, Claude reprints the full document after each round of feedback so I can see the latest version, doesn't it?**

No. The doc-coauthoring skill in Anthropic's anthropics/skills repository rules that out. For its Iterative Refinement step, the last of six steps for each section, the instruction reads: "Use `str_replace` to make edits (never reprint the whole doc)". How Claude reports an edit depends on where the document is kept. When working in an artifact, Claude provides the link to the artifact after each edit. When working in a file, Claude just confirms that the edits are complete. The skill tells Claude to continue iterating this way until you are satisfied with the section.